Preserved thinking applies to Claude models that run the prefix check, a test that the content ahead of a thinking block hasn't changed. Its job is to determine whether the model can use a thinking block, meaning reasoning from an earlier turn, once your code sends it back. On such models, Claude Sonnet 5.6 and Claude Fable 5.1 among them, a block is tied to what preceded it and to the model. Blocks from some models carry a further tie to the account.